**Q: I assumed `source` on a skill was a plain string like "custom" and the dates were Unix numbers. Is that how the Claude API returns them when I retrieve a skill?**

Neither assumption matches the example 200 response of the beta Get Skill endpoint, `GET /v1/skills/{skill_id}`. There, `source` is an object, `{"type": "custom"}`, so the word `custom` is read from `source.type`. Don't confuse that with the top-level `type`, whose value is `"skill"`. Both `created_at` and `updated_at` are timestamp strings such as `2024-10-30T23:58:27.427722Z`. The `id` looks like `skill_01JAbcdefghijklmnopqrstuvw`, although the format and length of skill IDs may change over time.